**Has anyone actually saved a host list for this person?**

*Claude for Government admin. I see no hosts for a member, but can't tell if that's the untouched default or an empty list somebody saved. How do I check?*

On the **Config** page, open **Compare config across levels**, look up the member, and select **Final only**. Then read the **Set by** value for **Allowed network hosts**, the list of hostnames that tools may reach. If it says **Anthropic default**, your agency has saved no list for that member.

The difference matters on Claude Desktop 6.6395.0 or later. There, any saved list that applies to the member, including an empty one, limits the Code tab's preview to the listed hosts and `localhost`.